Laptops across a publishing house seem stuck on an old Claude Desktop version. Endpoint administrator Ravi's dashboard shows a green "true" beside the last update-related settings change, so he had concluded that new versions were installing themselves.

He read it backwards. In the Claude Compliance API feed (`GET /v1/compliance/activities`), a `ClaudeOrganizationSettingsUpdated` activity logs the Claude Desktop "Auto-updates" setting, which decides whether the app downloads and installs new versions on its own, as `claude_desktop_auto_updates_disabled`. The value is inverted relative to the setting's name: true means "Auto-updates" is off, and false or null means it is on.

```json
{
  "type": "claude_desktop_auto_updates_disabled",
  "previous_value": null,
  "current_value": true
}
```

This entry says "Auto-updates" was on before the change and is off after it. The same reading applies to both `previous_value` and `current_value`.